To produce the message `Created new tab with tab_id: tab-3, URL: about:blank. It is now the current tab.` for Claude, an executor for the Claude API's browser use tool (`browser_toolset_20260801`) sends a `browser_state` block that lists every open tab, including this active entry:

```json
{ "tab_id": "tab-3", "title": "", "url": "about:blank", "active": true }
```

The block also needs `"state_changes": [{"type": "tab_opened", "tab_id": "tab-3"}]`, with exactly one `tab_opened` change whose identifier matches the active entry. This is the successful answer to a `new_tab` call, which arrives with empty `input` and asks the executor to open a tab and make it active.